**Q: No research connector, limited time. Which cites in a termination memo do I check first?**

The `termination-review` skill in Anthropic's employment-legal plugin (claude-for-legal repository) names four topics as the highest-fabrication areas in termination-law memos. They are final-pay timing, OWBPA group/individual distinctions (the federal release rules for employees 40 or over), state-specific NDA and non-disparagement rules (e.g., CA SB 331), and NLRB positions (e.g., McLaren Macomb).

The list appears in the skill's sample wording for the reviewer note's Sources line, used when no legal research connector returned results or none is configured and the citations come from training knowledge. That wording ends by telling the reviewer to "spot-check those first."